A `400` response whose message ends in "an organization that may use customer-managed encryption keys" identifies one particular Bundle error in the Claude Tag API, a Claude Enterprise-only beta. One full form reads "this API stores no {credential or domain} for an organization that may use customer-managed encryption keys". The other is "{field}: entries cannot be added through this API for an organization that may use customer-managed encryption keys". The braced text changes from request to request. Both messages belong to the code `cmek_not_ruled_out`.